**Which tools in the Zoom for Claude connector deal with finding meetings and what came out of them?**

Four tools in the Zoom for Claude connector have names tied to meetings, recordings, and their materials: `search_meetings`, `recordings_list`, `get_meeting_assets`, and `get_recording_resource`. The connector's tool list on the Claude marketplace also has three more generally named tools: `search`, `search_describe_capabilities`, and `ask`. The listing gives these tool names without parameters or individual descriptions. It does state what the connector does overall, which includes searching Zoom meetings in natural language, retrieving meeting assets like AI summaries and whiteboards, and accessing recording resources such as transcripts and playback links.